Cowork, Anthropic's product that lets Claude complete tasks autonomously with a user's files, did not go out to all of Thomson Reuters when it reached early access. The company instead piloted it with a small group of employees who were already sophisticated Claude users. CTO Joel Hron told Anthropic that this "gave us a controlled way to evaluate how agentic workflows perform against real enterprise tasks."